**Q: Enterprise search on my phone: yes or no?**

Yes. Claude's enterprise search project, the pre-configured "Ask Your Org" project for searching your company's connected tools, is fully functional on Claude Mobile for both iOS and Android. The same goes for Claude Desktop and the Claude web app, because the search project mirrors the availability of regular projects.

The plan requirement still applies: enterprise search is a feature of Claude for Work, meaning the Team and Enterprise plans, and an Owner has to complete the initial setup before other members of the organization can use the project.